**Reference table: setting or prompt? Matching Claude Opus 5 costs to controls**

Spending on a Claude Opus 5 agent comes from several places, and each has its own control. Effort is the parameter that governs how much the model thinks, and subagents are helper agents that the main agent launches.

| Source of cost | Control | Kind |
|---|---|---|
| Thinking tokens | A lower effort level | Setting |
| Too many subagents | Delegation guidance or deterministic caps | Prompt or setting |
| Long files on disk | Length calibration | Prompt |

**Thinking.** Claude Opus 5 has thinking on by default. It can be disabled only at effort `high` or below, and `thinking: {"type": "disabled"}` with `xhigh` or `max` returns a 400 error. Disabling it can occasionally put tool calls or internal XML tags into the visible text, and the primary mitigation is to leave thinking on and lower effort. On most tasks, `low` effort with thinking outperforms disabled thinking at similar cost.

**Subagents.** Claude Opus 5 delegates more readily than prior models. Delegation is worthwhile for genuinely independent, sizeable tracks of work and multiplies cost and time on small ones. In Claude Code or the Claude Agent SDK, the caps are the `CLAUDE_CODE_MAX_SUBAGENT_SPAWN_DEPTH` and `CLAUDE_CODE_MAX_CONCURRENT_SUBAGENTS` environment variables and the SDK's `max_budget_usd` option (`maxBudgetUsd` in TypeScript). Older Claude Code versions lack them, so update Claude Code and any pinned SDK before moving a harness to Claude Opus 5.

**Files.** Reports, Markdown documents, and summaries that Claude Opus 5 writes to disk often run longer than on prior models, apart from how long its chat replies are. A product with Claude-authored documents should tell the model to match length to the task, covering the substance without filler sections, redundant summaries, or boilerplate.